**One layer moves, the other stays: mid-session edits and listed agents**

Imagine a helper agent whose definition blocked `ads.example.com` for `web_fetch` when a multiagent session began. Later, the developer updates the idle session's tools with new domain lists. The helper still has `ads.example.com` blocked, because in the Claude Managed Agents beta that update leaves a listed agent's own lists untouched. They remain as the definition set them at session creation. This holds for both `allowed_domains` and `blocked_domains` of an agent listed in the `predefined_agents` list of `subagents`.